**Tool names in the `server_tool_results` lists of `anthropic_beta_bedrock_agent`: case-sensitive, right?**

Right. The Anthropic Terraform provider's `anthropic_beta_bedrock_agent` data source, which describes a Managed Agents agent on Amazon Bedrock, has two tool lists under `tools.agent_toolset_20260401.configs.web_fetch.url_sources.server_tool_results`. The list at `except.tools` names tools whose results do not contribute fetchable URLs, and the list at `only.tools` names tools whose results do. Each entry in either list carries one read-only string, `name`, which is the name of the tool. That name is compared exactly, so upper and lower case letters count as different. A name that differs from another only in capitalization is therefore not a match.